**The service my team uses isn't in Claude Desktop's connector directory. I take it Claude Code in the desktop app just can't talk to it?**

A missing listing doesn't rule it out. Connectors in the Claude Desktop Code tab are MCP servers with a graphical setup flow, and the directory is only one way to get them. For an integration that the directory lacks, you have two routes. One is to add an MCP server manually. The other is to create a custom connector, which the help article at https://support.claude.com/en/articles/11175166-getting-started-with-custom-connectors-using-remote-mcp covers for remote MCP.